**Since the Claude desktop app updated, local sessions in the Code tab won't start for anyone at our company. We do cap Claude Code versions. Related?**

Very likely. The desktop app has its own copy of Claude Code, and an app update can make that copy newer than the ceiling in your `requiredMaximumVersion` managed setting, which is the newest version your organization allows to start. When that happens, local sessions in the Code tab don't start.

To hold that copy steady on macOS and Windows, turn off the desktop app's auto-updates. One exception matters for Windows fleets: if the app was installed from the Microsoft Store, the Store still updates it.